**Q: My bot has decided on each Claude Enterprise limit increase request. What does it send for each outcome? We post results to employees ourselves.**

With the Spend Limits API, an approval takes the request ID plus the new cap as an `amount` string in minor units, such as cents. A denial goes to the deny endpoint with the same ID. In Python, call one or the other:

```python
client = anthropic.Anthropic()
increase_requests = client.beta.organization.spend_limits.increase_requests

# Approve
increase_requests.approve(
    "slir_01AbCdEfGhIjKlMnOpQrSt", amount="75000", suppress_notification=True
)

# Or deny
increase_requests.deny("slir_01AbCdEfGhIjKlMnOpQrSt", suppress_notification=True)
```

Since your own system notifies the requester, `suppress_notification=True` (`suppress_notification: true` in the request) fits your case. Both calls need the `write:spend_limits` scope.